**We deploy Claude across several clouds. Where can I compact a conversation on demand and still have the thinking in the remaining turns count?**

You want the append-only form of on-demand compaction, beta `compact-2026-09-04`, in which thinking in the kept turns stays valid under preserved thinking. Five platforms offer it: the Claude API, Claude Platform on AWS, Google Cloud Vertex AI, Microsoft Foundry, and Claude in Amazon Bedrock (`bedrock-mantle`). The compaction request carries this field:

```json
"compaction": {"type": "summarize"}
```

Send the beta header on that request and on every request that carries the resulting `compaction` block. A platform being on the list doesn't cover every model, because the supported models differ by platform.